"Server tool" on the Claude API means an Anthropic-provided tool that runs on Anthropic's infrastructure: web search, web fetch, code execution, advisor, tool search and the MCP connector. "Client tool" means Anthropic defines the schema while your application performs the execution: memory, bash, text editor, computer use, browser use and wait. Whichever kind you pick, it goes in the request's `tools` array beside any user-defined tools.